**The `pooled_spend` table**

`pooled_spend` is a Claude apps gateway table, present from gateway v2.1.316, that records each group's monthly spend against its pooled budget. A pooled budget is one monthly budget for a whole group, as opposed to a group cap, which each member inherits per seat. Amounts are in cents. The table is retained for `admin.spend_retention_months`, default 13, the same setting that governs the per-principal `spend` table.